**Q: Our LLM gateway labels non-streaming replies as `text/plain`, though the body is a proper API message. I remember Claude Code rejecting that. Is it still a problem?**

That rejection applied before v2.1.271. In those versions, a reply carrying a valid Claude API message under a non-JSON content type such as `text/plain` ended the turn with the "API returned an empty or malformed response" error. Some LLM gateways use that content type for the non-streaming reply, which Claude Code requests when it retries a failed streaming request.

On v2.1.271 or later, the error means that the body itself isn't a Claude API message, for example an HTML page, an empty body, or JSON in another format. Check your version if a valid `text/plain` reply still fails.